# How to audit what sessions behind a self-hosted Agent Proxy can reach

The self-hosted Agent Proxy (public beta, requires Claude Tag) sits between Claude Code sessions in a self-hosted environment and the services they call. A session can send anything it has read, your code or an API response for example, to any host within its reach, so the list of reachable hosts is worth checking carefully.

1. **List your bundles.** A bundle is a named set of access, such as connectors and allowed domains. Every host that a bundle allows is a possible destination for session data.
2. **Note the Slack placements.** A bundle that applies to Slack, a workspace, or a channel serves Claude Tag sessions there. Unless you restrict who can use Claude in Slack, people without a Claude account can ask Claude to use it.
3. **Flag bundles with Everywhere on.** These also serve other cloud sessions, such as those from claude.ai/code and those in Anthropic-hosted environments, and they can't be narrowed to one self-hosted environment.
4. **Add the access that has no bundle.** An admin can add a connector or domain straight to Slack, a workspace, or a channel, and Claude Tag sessions there get it. A connector whose page has **Everywhere** set under **Assign access** reaches other cloud sessions too.
5. **Include the defaults.** Some Anthropic hosts are allowed by default. You can block requests to them.
6. **Trim the result.** Keep only the hosts, methods, and paths that sessions need. When the decision depends on what a request contains, install a request hook, which can block a request within the hook's own limits.